**Q: Someone told me Brainlabs has Claude turning out branded decks with no designer involved. True?**

That matches Anthropic's case study on the media agency. Brainlabs built a brand skill, one of the custom extensions in its Claude Cowork skills library, that produces presentation decks, social graphics and one-pagers. The case study says these outputs stay on-brand without a designer in the loop. The brand skill is one of two examples that Brainlabs is described as having invested in heavily, the other being its SEO audit skill. Both sit in a library that reached roughly 400 employee-authored skills in four weeks and spans the agency's full range of work.